**Q: First screen of product-legal setup: does it start by choosing between a short and a long version?**

A: Yes. The cold-start-interview skill in the product-legal plugin (Anthropic's claude-for-legal repository) tells Claude to show what it calls a "fork-first" preamble before asking anything else. The fork is the choice between a quick setup and a full one. The preamble is capped at 3-4 short lines. It says who the plugin is for, summarizes what the 2-minute and 15-minute paths cover, and ends on the question "Quick or full?" Claude is then told to wait for your pick before showing anything else, so the orientation and the interview questions come only after you have chosen.